After a project ends, Mei wants to detach a client's documentation service from Claude. She attached it from the terminal with `claude mcp add --web`, so she reaches for `claude mcp remove` to undo it.

That command can't remove it. What she added is a connector, a remote MCP server stored on her claude.ai account, and adding it didn't change her Claude Code configuration. To take it off her account, she goes to claude.ai/customize/connectors and removes it there.

If she only wants Claude Code to stop using the service, she doesn't have to delete it from her account. She can disable the claude.ai connector in Claude Code instead, which is the option for that narrower goal.